**Does `read:compliance_org_data` let me list users?**

*My Claude Compliance Access Key has the org data scope. Users belong to the organization, so I figured that covers member lists. Wrong?*

Wrong on that point: listing users and reading group membership take `read:compliance_user_data`. The org data scope describes the organization rather than who is in it.

In the Compliance API, `read:compliance_org_data` reads three things. The first is organization metadata: names, types, roles and groups. The second is the effective settings in force for organizations under the parent organization. The third is an organization's Security posture, which is the current results of most of its security controls, along with the attestations shown in the response. So the key can see that a group exists, while seeing the group's members needs the user data scope.